Mei keeps the notes for a newly sponsored Model Context Protocol (MCP) group in a shared online document, and members keep asking where the official description of the group is supposed to be published.

That description is the group's charter, and it lives in the `modelcontextprotocol/modelcontextprotocol` repository on GitHub. The folder depends on the type of group:

```
docs/community/working-groups/<name>.mdx    (working group)
docs/community/interest-groups/<name>.mdx   (interest group)
```

Because Mei's group is an interest group, she creates the file under `docs/community/interest-groups/`, putting the group's name in place of `<name>`. A working group would use `docs/community/working-groups/` instead. She fills the new file by copying in `.github/CHARTER_TEMPLATE.mdx` from the same repository and replacing its placeholders.